Lena has read the Model Context Protocol specification from start to finish and designed a server for her library catalog against it. She assumes that anything the standard allows will work once people add the server to Claude, so she hasn't checked anything Claude-specific.

That assumption needs testing before she builds. Claude's MCP client, the part of Claude that connects to MCP servers, implements a subset of the MCP specification. It also has its own callback URL and its own size and timeout limits.

In practice Lena has three checks to make. She should confirm that each protocol feature she relies on is one Claude supports; resource subscriptions and sampling, for example, aren't supported yet. If she uses OAuth, she should allow `https://claude.ai/api/mcp/auth_callback` for the hosted surfaces and a loopback redirect for Claude Code. And she should keep tool results and call durations within Claude's limits.